During a code review, one engineer calls a model string an alias, another calls it a pinned snapshot, and a third simply calls it the model ID. These are separate terms in Claude model naming, and the way to settle which one applies is to read how each works on Claude Platform. That explanation appears at https://platform.claude.com/docs/en/about-claude/models/model-ids-and-versions, on the page called "Model IDs and versioning."